**Code review: usage logging and retries in a Claude streaming client**

This review covers a client that consumes raw streaming events from the Claude Messages API. It serves web search requests on `claude-opus-5-6` and also streams from an older model, `claude-haiku-4-5-20251001`.

**Comment 1: input tokens are recorded too early.** The change stores `input_tokens` from `message_start`, the first event of the stream. With web search, the figure in the closing `message_delta` event can be far larger. One example on `claude-opus-5-6` opened at 2,679 input tokens and ended at 10,682. Please log the later figure too:

```sse
event: message_delta
data: {"type":"message_delta","delta":{"stop_reason":"end_turn","stop_sequence":null},"usage":{"input_tokens":10682,"cache_creation_input_tokens":0,"cache_read_input_tokens":0,"output_tokens":510,"server_tool_use":{"web_search_requests":1}}}
```

**Comment 2: the search count is available directly.** The event above gives it at `usage.server_tool_use.web_search_requests`, next to the input, output and two cache token counts.

**Comment 3: the retry path discards received text.** On a dropped connection, the change resends the original request. Claude 4.5 and earlier models, including `claude-haiku-4-5-20251001`, can pick up where a stream broke after a network problem, timeout or other error, so the whole response need not be processed again. Keep what arrived, send a new request with that partial output as the start of a new assistant message, and stream the remainder. Restrict this path by model: on Claude 4.6 and later, including `claude-opus-5-6`, the partial output goes in a user message with an instruction to continue. Streams with structured outputs or strict tools should be discarded and resent instead.